**The `EffortSlider` keybinding context**

`EffortSlider` is a context in Claude Code's keybindings file, `~/.claude/keybindings.json`, where a context says which part of the interface a block of bindings affects. This one covers the slider that opens when you run `/effort` with no arguments. Its actions carry the `effortSlider:` prefix and can be assigned to other keys, with one limit: the slider's Enter and Escape keys can't be rebound.